The tres-ledger-link skill, from the TRES Finance plugin for Claude Code, gives Claude two rules for collecting filters. First, if a filter is ambiguous, Claude should ask before generating the link; examples are "USDC" when the organization has multiple USDC variants and "Q1" given without a year. The stated reason is that a wrong value silently produces a broken or empty view. Second, only filters the user explicitly asked for go into the URL, since the TRES Finance dashboard fills in defaults for everything else and extra parameters just add noise.